**Plan mode in Claude Managed Agents**

Plan mode is one of the Claude Agent SDK features that becomes the client's responsibility in Claude Managed Agents (beta). Its replacement uses two sessions, where a session is a run of an agent whose history is stored server-side. The first session is planning-only and yields the plan. The second session runs that plan. Both are created in the usual way, with `client.beta.sessions.create()` in the Python SDK or `POST /v1/sessions` over HTTP.